The managing director of an escape-room franchise clicks a phishing link, and their logged-in claude.ai session may have been copied. The developer checks the servers, finds every stored secret untouched, and is ready to close the ticket.

If the director is an Owner or Primary Owner, it should stay open. In Claude Enterprise, an Owner can create both MCP tunnel tokens, the connect token and the setup token. The session alone is therefore enough to add a certificate authority (CA), run a proxy that Anthropic trusts, and read requests, including OAuth tokens.

A compromised content delivery network (CDN) is another path to the same outcome. It can steal an Owner's session or both tokens in transit, and the tunnel's TLS session doesn't stop it from adding its own CA and receiving your requests. When an Owner's account could be exposed, follow the compromise response.